The Plugins API of the Claude API is available to Claude Enterprise organizations only. That restriction covers Remove Plugin Installation Setting, the endpoint at `DELETE /v1/organizations/plugins/{plugin_id}/installation_settings/{target}` that removes an organization-owned Plugin's own installation setting. Two kinds of organization cannot use the Plugins API: Claude Platform (Claude Console) organizations, and organizations that have HIPAA readiness enabled.